**Google Cloud, Anthropic managed: what URL and auth do I use for listing work items?**

With Claude Models on Google Cloud (Anthropic managed), the beta List Work Items endpoint lives under `claude.googleapis.com`, and the URL path includes your project and workspace ID before `/invoke/v1/environments/$ENVIRONMENT_ID/work`. Authentication uses Google Cloud credentials instead of the environment key: the bearer token is the output of `gcloud auth application-default print-access-token`.

```bash
curl https://claude.googleapis.com/v1/projects/$ANTHROPIC_GOOGLE_CLOUD_PROJECT/locations/global/workspaces/$ANTHROPIC_GOOGLE_CLOUD_WORKSPACE_ID/invoke/v1/environments/$ENVIRONMENT_ID/work \
    -H 'anthropic-version: 2026-10-21' \
    -H 'anthropic-beta: managed-agents-2026-04-01' \
    -H "Authorization: Bearer $(gcloud auth application-default print-access-token)"
```

Fill in the project, workspace and environment variables. The location segment of the path is `global`, and the `anthropic-version` and `anthropic-beta` headers are sent alongside the token.